Only the best candidate from each run gets human review, because a validator model and a set of evaluations screen out most proposed detection changes beforehand. Human control remained at the end of the process: as of Anthropic's case study, every fix was still reviewed, validated and deployed by a person. This describes the self-healing loop at Doppel, the social engineering defense platform, where Claude diagnoses misses and proposes changes.